Two to three times more customer volume with the same team size, and conversion rates 40-60% higher than before, are results reported across the customer base of Vambe, a Chilean conversational AI startup that runs on Claude. The Claude Platform case study measures the conversion gain against earlier sales processes, which included manual workflows as well as prior AI models.